A consulting firm's IT lead, Hana, would like to try Claude in her own mailbox before three hundred consultants get it. She had planned to borrow a spare laptop for the trial.

No separate machine is needed, because Outlook add-ins are installed on a mailbox, and the manifest deployment of Claude for Outlook lets her pick the audience. After she uploads the add-in's manifest file under Settings, Integrated apps in the Microsoft 365 Admin Center, she chooses one of four deployment scopes: the entire organization, specific people, specific groups, or just herself for testing. Hana picks herself, reviews the settings, and selects Finish deployment.

One step remains after that. She must complete the Microsoft Graph admin consent step. Features of Claude for Outlook that look beyond the open email, such as triage, search, and free/busy lookups, need that one-time approval to read the mailbox.